**Incident review template: unexpected web activity in a Claude Managed Agents session**

Use this template when a research agent on Claude Managed Agents reached a site that nobody expected, or failed to reach one that it needed.

**1. Web restrictions.** Record the `allowed_domains` and `blocked_domains` rules, which restrict web search and web fetch. State whether a validation error was raised for them. State whether anyone edited them mid-session, since such changes have their own documented behavior. Record `allowed_hosts` and the organization's Console web settings too, because both also apply in a session.

**2. Permission policy.** Name the policy on the tool involved: `always_allow`, `always_ask` or `auto`. Policies are configured per tool and extend to custom tools, so another tool's setting is not evidence. If the policy was `auto`, which has three possible outcomes, note the outcome that occurred. Copy the event fields `evaluated_permission` and `evaluation`.

**3. Event record.** List the event types seen. Describe how the client handled stream-first ordering, whether it reconnected and deduplicated, and whether any steering took place. Attach the logs, traces and usage telemetry that observability exposes.

**4. Resource state.** Agents go through create, update, list-versions and archive, so list the versions and note recent updates. Give the session's status transitions, say whether it was idle or terminated, and note any resume, which is subject to resume rules. Describe the environment's cloud and networking config. Environments have management endpoints and a reuse model, so record whether this one was reused.

**5. Finding.** Identify which of the four areas explains the behavior.